**Q: Setup needed before Claude in Chrome preps my meetings?**

Two tabs and two logins. With the Claude in Chrome extension installed, open Google Calendar so that it shows tomorrow's date, and open Gmail in another tab. Make sure you are logged into both. This context is required for calendar prep, because Claude reads your calendar and email directly in the browser. Once you give it the task, Claude navigates between the two tabs to gather context for each meeting, cross-referencing attendees, email threads, and meeting details.